Ten `aws-external-anthropic` actions, covering storage, programs, workspace policy and compliance, have to be allowed on `Resource: "*"` if you write your own IAM policy for Enterprise Frontier Safeguards setup. This applies on Claude Platform on AWS, where the feature is in beta. Their absence from the "IAM actions for Claude Platform on AWS" page is no reason to drop them. If you'd rather not list the storage permission yourself, the principal you sign in with can use the policy that includes it, `AnthropicFullAccess`.